Jotform App Builder, a connector for Claude, works from a description. According to its marketplace listing, the user says what they want to build, and the connector generates an app that is ready to use. That first result does not have to be final, because the listing adds that the user can go on refining the app through conversation in Claude.